**From deprecation warning to hard stop: credential flags in the `ant` CLI**

A deprecation warning that users of Anthropic's `ant` CLI have seen since v1.27.0 turns into a failure in version 2.0.0. Secrets given as flag values can be read from process listings and shell history, so the tool stopped taking an API key or authentication token that way. The two removed flags are `--api-key` and `--auth-token`, and using either ends the run with `flag provided but not defined`.

```bash
# Before
ant --api-key "$KEY" models list

# After, from the environment
export ANTHROPIC_API_KEY="$KEY"
ant models list
```